**Where five React Native meeting problems are collected**

A developer whose React Native app cannot join or start a Zoom meeting, misuses a provider or hook, has trouble initializing on iOS, or risks a language-related crash on Android can find all five problems covered in one file. That file is `skills/meeting-sdk/react-native/troubleshooting/common-issues.md`, the React Native troubleshooting guide for the Zoom Meeting SDK. It ships inside the partner-built Zoom plugin for Claude, under `partner-built/zoom-plugin` in the GitHub repository anthropics/knowledge-work-plugins.